# Code review: a report-building subagent in the TypeScript Agent SDK

The submitted change configures a subagent with `AgentDefinition`, the TypeScript Agent SDK type for subagents defined programmatically. `reportsServer` is an object returned by `createSdkMcpServer()`.

```typescript
const reportBuilder: AgentDefinition = {
  prompt: "You assemble weekly reports.",
  mcpServers: [{ reports: reportsServer }],
  autoCompactWindow: 50000,
  background: true
};
```

**Blocking: `description` is missing.** The type requires exactly two fields, `prompt` and `description`. Add a natural language sentence saying when this agent should be used.

**Blocking: the server is in the wrong place.** A `createSdkMcpServer()` server has to be registered through `mcpServers` on `Options`. With SDK v0.3.327 or later, the object passed on the agent is ignored and a `CLAUDE_SDK_AGENT_IN_PROCESS_SERVER` warning appears.

**Blocking: `autoCompactWindow` is too small.** The field lowers the auto-compact window while the agent runs as a subagent, and it takes a token count of `100000` or more. Check the installed version as well, because the field needs v0.3.296 or later.

**Suggestion: add a turn limit.** `background: true` makes the agent run as a non-blocking background task when invoked, which matches the intent. `maxTurns` would cap how many agentic turns, meaning API round-trips, it takes before stopping.

Revised definition, with `reportsServer` moved to `Options`:

```typescript
const reportBuilder: AgentDefinition = {
  description: "Use when the weekly report is requested",
  prompt: "You assemble weekly reports.",
  autoCompactWindow: 100000,
  maxTurns: 20,
  background: true
};
```